**Honestly dreading this: if our older skills are a poor fit for Claude Fable 5, am I stuck rewriting all of them by hand?**

Some review is yours to do, but the model can share the work. The concern is real: skills built for prior models are often too prescriptive for Claude Fable 5, and they can make its output worse. Go through them and consider removing older instructions wherever default performance is better without them.

Claude Fable 5 also does a good job of updating skills as it works, based on what it learns from the current task. A practical split is to trim the over-specified instructions yourself, then let Claude Fable 5 revise a skill during real tasks as it finds out what helps.